A `catch` block around an Anthropic PHP SDK call usually receives the very exception that a middleware threw, with two departures from that rule. If it gets an `APIConnectionException` instead, the middleware may have thrown a PSR-18 `ClientExceptionInterface`, which the SDK handles as a connection error. If the attempt was retried and the exception arrived unchanged only when retries ran out, that matches the handling of `Anthropic\Core\Exceptions\RetryableException`.